Several persistent memory containers can exist in a Claude Managed Agents (beta) workspace, for example one for release notes and one for style rules, and each can be labeled when it is made. The label goes in `name`, an explanation goes in `description`, and additional data goes in `metadata`:

```
POST /v1/memory_stores

{"name": "style-rules", "description": "Writing conventions for the docs agent"}
```

Such a container is a memory store, which lasts across sessions, and the request that accepts these three fields is CreateMemoryStore.